**Q: A teammate told me the Figma plugin for Claude Code only reads designs and can't turn them into code. Is that right?**

No, your teammate is mistaken. Producing code is one of four capabilities that the Figma plugin's marketplace listing on claude.com names. According to the listing, the plugin lets Claude Code users access design context, extract component information, retrieve design tokens, and translate designs into "production-ready code with pixel-perfect fidelity." The first three of these involve reading from a Figma design file, and the fourth turns the design into code. The phrases "production-ready" and "pixel-perfect fidelity" are the listing's own description of the output. The plugin also provides a dedicated command for the job, `/implement-design`, which translates Figma frames into code.